**Bug triage board: four reports about how Claude Sonnet 5.5 responses end**

All four reports come from a PHP service that calls Claude Sonnet 5.5, a model that uses adaptive thinking by default, through the Claude API.

**Report 1: "The stop sequence was ignored."** The reporter set `display` to `"summarized"` and believes that Claude wrote the sequence while reasoning. *Working as designed.* `stop_sequences` are matched only outside thinking, so a sequence written during thinking doesn't end the response.

**Report 2: "The JSON response has no explanation."** The request uses `output_config.format`. *Working as designed.* The text block holds only the JSON, and thinking is the place where Claude works out the answer.

**Report 3: "The answer is shorter than `max_tokens` but got cut off."** *Raise the limit.* Thinking tokens and text tokens share `max_tokens`, and Claude stops writing at that number. A teammate worried that a value above 21,333 would be refused. Without streaming, the Go SDK gives an error for `MaxTokens` over that figure and the Rust SDK for `max_tokens`, but the PHP SDK never refuses for the models on the Claude models list. C#, Java and the CLI behave like PHP. The request runs until its timeout.

**Report 4: "The partial thinking block is missing from `content`."** This request had Resumable Messages turned on. *Working as designed.* An unfinished `thinking` block is left out of `content`, carries no signature and can't be sent back. The service has to continue with the Resumable Messages token, since nothing else continues that block.